Months ago, a florist's delivery-planning app switched off one of its Anthropic alert subscriptions and registered a fresh one at the same web address. Now a developer tries to switch the old one back on as a spare, and the call returns a `409`.

The rule comes from organization webhooks, in beta on the Claude API: two enabled organization webhook endpoints can't share a URL. Any request that would produce that situation is refused with a `409`. Here the offending request is the update, `POST /v1/organizations/webhooks/{webhook_endpoint_id}`, with this body:

```json
{"state": "enabled"}
```

The rule concerns enabled endpoints, and this update would make a second enabled endpoint at that address. To use the old endpoint, give it a different `url`, or first disable or delete the newer one. A `409` can also mean another request changed the organization's endpoints at the same time; only that case calls for a retry.